**Estimating the cost of reusing a manual**

The founder of an appliance support chatbot plans to upload product manuals once and have Claude consult them in customer conversations. His cost spreadsheet has rows for uploads, listings and cleanup jobs, and he assumes that reusing a stored manual costs nothing.

The Files API bills the other way around. These operations are free:

- Uploading files
- Downloading files
- Listing files
- Getting file metadata
- Deleting files

File content used in Messages requests, however, is priced as input tokens. Referencing a manual by its `file_id` spares him from re-uploading it with each request, but the content that a request uses still counts as input. He sets the file management rows to zero and budgets input tokens for the Messages requests that include a manual.